**The working indicator and Stop button in Claude Tag**

The working indicator appears at the bottom of a thread once Claude Tag starts a working session, the kind of session it opens for requests that need investigation, tools, or a longer exchange. The indicator includes a **Stop** button. If a tagged message has an emoji reaction but no indicator, Claude did not miss it. Claude picked the message up and is either still deciding what to do or answering directly in the thread.